How demanding and how long-running is the task? In Claude Managed Agents, Anthropic's hosted agent service, the answer settles which model goes into the agent config. A task that ranks among the hardest long-horizon work calls for `claude-fable-5-2` (Claude Fable 5.2). Everything short of that level stays with the default choice, which is `claude-opus-5-6`.